An app such as Xcode may need to hand an MCP server to Claude Code on a machine where the `disableSideloadFlags` setting is turned on. Claude Code has a key for that situation, `allowedMcpConfigFlagServers`, which permits the app to pass the server. Only managed settings, the ones deployed by the organization, can carry this key.